**Sharing a plugin with everyone in a repository**

A team that wants the same Claude Code plugin enabled for all contributors can record that choice in the repository's committed `.claude/settings.json`. The file turns the plugin on for anyone working there, but it does not remove the per-person step, since every teammate installs the plugin on their own computer. Of Claude Code's three install scopes (user, project, and local), this arrangement is project scope.